**Q: My MCP server already implements the experimental tasks feature from the `2025-11-25` spec. Can I just rename the capability to the new extension ID and carry on?**

No. SEP-2663, the Model Context Protocol Tasks Extension proposal (created 2026-04-27, status Final), says the experimental `2025-11-25` tasks feature is not wire-compatible with the `io.modelcontextprotocol/tasks` extension. The messages themselves differ. Under protocol version `2026-06-30`, the extension removes `tasks/result`, removes the `task` parameter on `CallToolRequest`, and has no `tasks/list`. Its methods are `tasks/get`, `tasks/update` and `tasks/cancel`. To interoperate with both designs, implement the two flows in parallel at the SDK level. The SEP records the design as accepted, so check the current MCP specification for later changes.